Generic design instructions, such as "don't use that color" or "make it clean and minimal," rarely create variety on Claude Sonnet 5. They tend to move the model from its default visual style onto a different fixed palette. Two approaches are reliable. One is to specify a concrete alternative design, which Claude Sonnet 5 follows precisely. The other is to have the model propose options before it builds anything.